**Can I make Claude think harder every time one particular Claude Code skill runs?**

Include the word `ultrathink` anywhere in the skill's content. A skill is a `SKILL.md` file of instructions that Claude Code loads when you type `/skill-name` or when Claude finds it relevant, and the word requests deeper reasoning when that skill runs. It has no required position, so it can sit within an ordinary instruction:

```yaml
---
name: migrate-component
description: Migrate a component from one language to another
---

Migrate the $0 component from $1 to $2. ultrathink
Preserve all existing behavior and tests.
```

Running `/migrate-component SearchBar JavaScript TypeScript` then carries the request for deeper reasoning along with the migration instructions.